**Q: Hi! Our IT person asked me what Claude does in the Claude for Manufacturing plugin when we need a connection step it doesn't have written down. Is it allowed to fill in something plausible?**

It is instructed not to. The plugin's `known-systems.md` reference keeps a table of setup steps for its four supported connectors, and it tells Claude never to describe a step missing from that table. It names examples of what is off limits: "install it from the connector directory," "sign in and authorise," or any service name the table does not list.

Where a row marks something as unconfirmed, Claude is told to call it unconfirmed. When a customer needs a step the table lacks, the instruction is to say that the step is not documented there and to point the customer to the vendor's own setup guide.